**Q: When Claude on iOS analyzes my Apple Health data, do I get actual graphs or just paragraphs of numbers?**

You often get graphs. Claude displays health insights as native iOS charts directly in the conversation, in three forms:

- **Bar charts** compare activity across days or weeks.
- **Line charts** track trends over time, such as pace, heart rate or weight.
- **Progress indicators** show goals and milestones.

The charts are interactive, and tapping a chart element shows more detail about that data point. A request like "Show me how my resting heart rate has changed over the past three months" is the kind of trend a line chart covers.

Health features are in beta, require a Pro, Max or Ultra plan, and are limited to US users. Claude is not a medical device and cannot provide medical guidance, so always consult a licensed professional.